# Worked example: MCP Inspector behind a TLS reverse proxy

A developer wants to open the MCP Inspector at `https://inspector.example.com` through a reverse proxy and to review MCP Apps in the **Apps** tab. The Inspector binds `127.0.0.1` by default and its backend spawns processes, so this exposure is a deliberate choice, and the developer leaves `DANGEROUSLY_OMIT_AUTH` unset because other people can reach the address.

```
ALLOWED_ORIGINS=https://inspector.example.com
MCP_INSPECTOR_ALLOWED_HOSTS=inspector.example.com
MCP_SANDBOX_FULL_ADDRESS=https://inspector-sandbox.example.com/sandbox
MCP_APP_ORIGIN_FULL_ADDRESS=https://inspector-apps.example.com
```

**Line 1.** Through the proxy, the browser sends the public origin as `Origin`, and that value does not match the bind host. `ALLOWED_ORIGINS` admits it.

**Line 2.** `MCP_INSPECTOR_ALLOWED_HOSTS` is needed when the proxy rewrites `Host` to a name missing from `ALLOWED_ORIGINS`; in that case the backend responds `403` without it. Writing `.example.com` accepts the domain and its subdomains.

**Line 3.** MCP Apps depend on a sandbox, which is a separate listener on port `6275` unless `MCP_SANDBOX_PORT` changes it. That port has to be exposed or forwarded along with the web port. The Inspector advertises the sandbox as `http://<bind host>:6275` by default, and an `https://` page blocks that as mixed content. `MCP_SANDBOX_FULL_ADDRESS` supplies the public address instead.

**Line 4.** `MCP_APP_ORIGIN_FULL_ADDRESS` is for apps that declare `_meta.ui.domain`.

The sandbox and app addresses each use a distinct hostname here. Each must have its own hostname or port, and the Inspector refuses an address that shares its own origin. The developer browses at a name, which also avoids a further limit: MCP Apps cannot render at a bare IPv6 literal, because a bracketed IPv6 literal is not a valid CSP host-source.